To keep tutoring sessions light, the maker of a language-practice app plans to have each conversation summarized after only 20,000 input tokens, using her own wording for how the summary is written.

Server-side compaction on the Claude API fits the goal, because it summarizes the conversation inside the API. It is the `compact_20260112` edit in `context_management`, enabled with the `compact-2026-01-12` beta. Her number is too low, however: the trigger threshold must be at least 50,000 tokens. The lowest allowed setting, written for the TypeScript tool runner, looks like this:

```typescript
betas: ["compact-2026-01-12"],
context_management: {
  edits: [{ type: "compact_20260112", trigger: { type: "input_tokens", value: 50_000 } }]
}
```

Compaction has other options besides the trigger, including `pause_after_compaction` and custom `instructions`, which is where her own wording belongs.